"Tokens in auth.py last an hour; checking whether session.py refreshes them." A line like that, appearing after Claude Opus 5.6 has read one file and before it reads another, tells the human observer two things: the finding so far and the next step. It is addressed to that observer and is separate from the model's reasoning. Shown as a status line, it signals that a lengthy job is still moving. Claude Platform calls such notes progress updates, and their display setting on the Messages API is a beta.